Before handing his old desktop to a cousin, Marek checks which devices can control his Claude Code sessions. The Chrome browser on that desktop has been steering sessions for weeks, yet it isn't listed, and he never got a security email about it.

Under Trusted Devices for Claude Code Remote Control, a browser with a device-bound sign-in can enroll in the background. Such browsers tie the sign-in to a key on the computer using Device Bound Session Credentials (DBSC). A browser enrolled this way might not appear in the **Trusted devices** list and might not trigger the enrollment email.

Because it may be missing from that list, Marek ends its access elsewhere. He opens account settings at claude.ai/settings/account, finds the **Where you're logged in** list, and logs that browser out from there.